**Q: I assumed the Duvo plugin leaves credentials, OAuth and integrations alone and only handles cases and agent runs. True?**

That assumption is mistaken. The Duvo plugin in the Claude marketplace, which connects a Duvo workspace to Claude, lists several tools in this area. For connections, credentials and integrations, it has `createConnection`, `createCredential` and `createCustomIntegration`, plus two OAuth tools, `authorizeMcpOAuth` and `checkMcpOAuth`. It also has revision tools whose names all begin with `attachRevision`: `attachRevisionIntegrations`, `attachRevisionLogin` and `attachRevisionSecret`, for attaching integrations, a login and a secret to a revision.